**Q: Is the Base44 connector for Claude only good for starting new apps? I assume existing projects are out of reach.**

Existing projects are covered too. According to its listing in the claude.com marketplace, the Base44 connector supports three kinds of work on an app you already have: querying the app's data, updating its entity schemas, and iterating on the project. Entity schemas are the definitions of how an app's data is structured. The listing says all three can be done "without ever leaving Claude", so a question about your app's data, a change to its structure and a further revision of the project can all take place in Claude.